**How do I authenticate a curl call that deletes a Managed Agents session on Amazon Bedrock? I've got AWS credentials and I'm not sure where they go.**

Anthropic's example for the Claude API beta endpoint Delete Session (Amazon Bedrock) authenticates with AWS SigV4 request signing. Three pieces of the curl command handle it:

```bash
--aws-sigv4 "aws:amz:$AWS_REGION:bedrock" \
--user "$AWS_ACCESS_KEY_ID:$AWS_SECRET_ACCESS_KEY" \
-H "x-amz-security-token: $AWS_SESSION_TOKEN"
```

The `--aws-sigv4` option carries a string with your region and `bedrock` at the end. The `--user` option takes your access key ID and secret access key, joined by a colon. Your AWS session token travels separately, in the `x-amz-security-token` header. Add these to a `DELETE` request for `https://bedrock.$AWS_REGION.amazonaws.com/anthropic/v1/sessions/$SESSION_ID`.